**`client.beta.agents.create` without skills**

`client.beta.agents.create` in the Anthropic Python SDK defines a Claude Managed Agents agent (beta `managed-agents-2026-04-01`). An agent that will use repository skills, meaning skills discovered from a GitHub repository mounted on an Anthropic-hosted `anthropic_cloud` environment, can be created with just the standard toolset, `agent_toolset_20260401`, and a general-purpose system prompt. Nothing in the call refers to skills.

```python
reviewer = client.beta.agents.create(
    name="cookbook_reviewer",
    model={"id": "claude-sonnet-5-5"},
    system="You review notebooks in the repository mounted under /workspace. "
    "When the repository provides a process for a task, follow it.",
    tools=[{"type": "agent_toolset_20260401"}],
    betas=["managed-agents-2026-04-01"],
)
```